Within 24-48 hours is the window in which a processor should ideally tell a controller about a personal data breach, so that the controller can still meet its 72-hour regulatory deadline. A Data Processing Agreement that allows more than 72 hours may prevent timely notice to the regulator, so the standard position is to insist on the 24-48 hour window. Notification must in any case come without undue delay. Anthropic's legal plugin sets out this position in the DPA checklist of its compliance-check skill, which does not provide legal advice.